Claude Tag, the product that lets people tag Claude in their team's Slack channels, has a plan requirement: the Claude organization must be on a Team or Enterprise plan. Individual plans do not qualify, and neither do third-party deployments. An administrator should confirm the plan before starting to pair a Slack workspace with the organization.